**I assumed Claude Academy enrollments are permanent, with `withdrawn` being as close to removal as it gets. Can one actually be deleted?**

Yes. A Claude Academy enrollment is deleted when the member deletes their Claude Academy data, and also when the member deletes their Claude account. Either action is enough.

Withdrawal is something else: `withdrawn` is a value of `status.type` on an enrollment, and it means that the member withdrew from the course. Deletion isn't the only reason for an enrollment to be missing from `GET /v1/organizations/academy/enrollments`, either. The Admin API lists only current members' enrollments that count toward your organization, so a record is also absent once the person is no longer a member.